**The `Bash|PowerShell` hook matcher**

`Bash|PowerShell` is the matcher to use for Claude Code hooks that inspect shell commands. A matcher selects tools by their exact names, and Claude Code has two tools that run shell commands: Bash and PowerShell, the latter a preview feature that runs PowerShell commands natively. Naming both lets a single hook cover each of them:

```
Bash|PowerShell
```